**Design note: how retention and deletion affect Claude memory in an organization**

Claude's memory consists of entries saved from a member's chats and reused in later conversations. Chats and memory entries have separate lifetimes, which matters to Team and Enterprise owners reasoning about what persists.

**Deleting a chat leaves its memory entries in place.** This holds when a member deletes the conversation and when it is deleted under a retention period. A member who wants an entry gone deletes that individual memory, which is possible while memory is on.

**A custom retention period can apply to memory directly.** Two conditions must both hold: the organization has set a custom data retention period that covers chats, and the new unified Claude experience is on for the organization. In that case:

- An entry that hasn't been updated for longer than the period is deleted, and parts of an entry can be removed while the rest stays.
- Entries saved before the period was set are included.
- The rule keeps running while a member's memory is paused.
- Project memory is exempt. It is deleted when the project is deleted.

As with chats, Anthropic may retain content that its trust and safety systems flagged or that the law requires it to keep.

**Exports include memory.** Saved memory is part of data exports, and Enterprise data retention policies apply to chat search and to incognito chats.

**Incognito chats are not outside organizational policy.** Any user on Free, Pro, Max, Ultra, Team, or Enterprise can open one with the ghost icon in the upper right corner of a new chat outside a project. It isn't saved to memory or chat history, and Claude starts remembering again once it is closed. On Team and Enterprise plans, though, incognito chats are included in standard data exports and follow the organization's data retention policies.